The tool search tool in the Claude API loads deferred tools, those marked `defer_loading: true`, when Claude finds them by searching. Two setup choices are recommended alongside it. Keep the 3–5 most frequently used tools non-deferred. Also add a section to the system prompt that describes the available tool categories, such as "You can search for tools to interact with Slack, GitHub, and Jira."